Realized thinking tokens serve as the check on whether Claude's effort setting has any effect for a given model family. In a model × effort grid, each row is one model and a step right raises effort. After such a step, the thinking-token count is compared with the previous cell's before the step gets any credit. An unchanged count means the effort dial is dead for that family. Every cell further right is the same cell at a higher price, so the row is treated as exhausted.